**Two key types added to the Claude Console**

On August 27, 2026, the Claude Console began offering personal keys and service account keys. A personal key acts as you, and a service account key acts as a service account; each has the permissions of that account. A personal key stops working when you leave the organization, and a service account key stops when the service account is archived. For organization admins, these keys make it easier to track usage per account and ensure key usage is legitimate. Workspace API keys stayed supported as a legacy option.